An engineering lead named Marguerite oversees a very large C++ codebase for simulation software. She has been asked to write a short note for her team on what a proposed Claude Code add-on would offer, and she is especially concerned about how it copes with a project of that size.

The add-on is Clangd LSP, which integrates the clangd language server into Claude Code. Its marketplace listing names four key features:

- code intelligence with IntelliSense and symbol navigation
- real-time diagnostics and linting
- automatic code formatting
- background indexing for improved performance on large codebases

The last item answers her size question: the listing gives background indexing as the feature meant to improve performance on large codebases. Her note should also mention that each developer needs clangd installed on their own system.